**How to configure a v1 Node MCP server project**

These steps follow the Node/TypeScript MCP server guide in the mcp-builder skill of Anthropic's anthropics/skills repository. That guide covers v1 of `@modelcontextprotocol/sdk`, the Model Context Protocol (MCP) TypeScript SDK, and applies only to projects that already depend on v1.

1. Name the package `{service}-mcp-server`, substituting the service being integrated. Set `"type": "module"` and `"main": "dist/index.js"`, and require Node `>=18` under `engines`.
2. Add the four scripts `start`, `dev`, `build` and `clean`, along with the three runtime dependencies and three development dependencies from the template:

```json
"scripts": {
  "start": "node dist/index.js",
  "dev": "tsx watch src/index.ts",
  "build": "tsc",
  "clean": "rm -rf dist"
},
"dependencies": {
  "@modelcontextprotocol/sdk": "^1.6.1",
  "axios": "^1.7.9",
  "zod": "^3.23.8"
},
"devDependencies": {
  "@types/node": "^22.10.0",
  "tsx": "^4.19.2",
  "typescript": "^5.7.2"
}
```

3. Create tsconfig.json. Set `target` to `ES2022` and `lib` to `["ES2022"]`, and give both `module` and `moduleResolution` the value `Node16`.
4. Point `rootDir` at `./src` and `outDir` at `./dist`. Include `src/**/*`, and exclude `node_modules` and `dist`.
5. Switch on eight compiler flags: `strict`, `esModuleInterop`, `skipLibCheck`, `forceConsistentCasingInFileNames`, `declaration`, `declarationMap`, `sourceMap` and `allowSyntheticDefaultImports`.

The two files agree on paths. The `build` script runs the compiler, whose output directory is `./dist`. The `start` script and the `main` field both refer to `dist/index.js`, and `clean` deletes that directory. During development, `dev` watches `src/index.ts` with `tsx`.